`com.amazonaws.{region}.aws-external-anthropic` is the endpoint service name used to reach Claude Platform on AWS over AWS PrivateLink. Supply it when creating an interface VPC endpoint, and create that endpoint in the AWS region of your workspace. For a workspace in `us-east-2`, the name becomes:

```text
com.amazonaws.us-east-2.aws-external-anthropic
```

AWS's guide to accessing a service through an interface VPC endpoint covers the creation procedure.